Two weeks ago, Marcus, a paralegal who studies for the bar at night, got a daily schedule from the Law Student plugin in Anthropic's claude-for-legal repository. The scheduled days have now run out, and he wonders whether he has to start over.

He does not. The plugin's `study-plan` skill takes four flags, and two of them cover this cycle. `--build`, the default when no plan exists, gathers the inputs, builds the phase structure with a daily schedule for the first two weeks, and writes `study-plan.yaml`. That explains why his schedule stopped where it did. `--update`, the default when a plan exists, re-reads `session_history`, adjusts subject priorities and `weekly_hours`, and fills in the next stretch of the daily schedule.

```
/law-student:study-plan --update
```

Since Marcus already has a plan, running the skill with no flag gives the same result.